A vulnerability researcher pasted one long-lasting key into his shell profile months ago and uses it both for Claude Code sessions and for a nightly script against Anthropic's API. He reasons that hands-on use at the keyboard should be exempt. His team has now been granted Specialized Access in Anthropic's Cyber Verification Program.

No such exemption exists. Under Specialized Access, all Approved Users (people approved under the grant) and all workloads must authenticate with short-lived credentials issued and managed by the native identity service of each platform through which the customer reaches the model. On Anthropic's first-party API and Console, static or long-lived API keys are not permitted. The ban includes interactive access to Claude Console, Claude for Enterprise, Claude Code, and other Anthropic application surfaces, so the key must go from both his sessions and his script.